Late in the billing period, a paralegal asks Claude in a Slack channel to summarize a long thread, and Claude declines because of a spending block. He had half expected a cut-off summary with no warning.

Claude Tag handles spend limits by declining work that would exceed a limit rather than silently truncating it. A spend limit caps how much of the organization's usage balance Claude Tag can draw each billing period.

A user blocked by a limit can request more usage from their admin in Slack. The admin notification names whether the usage balance or the limit caused the block, which tells the admin what to fix. If it's the limit, the admin can raise it at `claude.ai/admin-settings/usage/claude-tag`. If it's the usage balance, raising the limit won't help, because setting a limit doesn't fund the balance.